The following link opens the new Claude Code session page in the Claude mobile app for iOS and Android:

```text
https://claude.ai/code/new?repo=acme/web-gateway&mode=plan&q=Find%20why%20the%20deploy%20failed
```

Its `repo` value selects the GitHub repository `acme/web-gateway`. Its `mode=plan` value turns on Plan mode, one of Claude Code's permission modes. Its `q` value places the text "Find why the deploy failed" in the prompt box. The person who opens the link sees the page filled in and can review it and send it. Without the app installed, the link opens in the browser instead, and `mode` is ignored there.